**Q: From a security standpoint, what's the catch with replacing MCP sessions with IDs that the model passes around?**

The main consideration is handle exposure. SEP-2567 (created 2026-03-11) replaces Model Context Protocol sessions with explicit state handles, which are server-minted IDs such as a `basket_id` that appear in tool results and arguments. These end up in places where session IDs did not: chat logs, subagent prompts, copy-paste buffers, and potentially other users' screens.

The SEP describes this as a change in exposure surface rather than a new class of vulnerability, since session IDs already carried capability in practice. Its guidance is for authenticated servers to validate `(handle, auth_context)` on every call, and for unauthenticated servers to use unguessable handles with a bounded lifetime.